**Limiting how much of a file the text editor tool shows**

By default, viewing a file with the Claude API text editor tool displays all of it. To cap the displayed content at a set number of characters, a request to the beta Messages endpoint (`POST /v1/messages`) can add a number of 1 or greater to the tool definition. That field is `max_characters`, available on version `text_editor_20250728`, whose tool name is `str_replace_based_edit_tool`. The definition below caps file views at 4,000 characters.

```json
{"type": "text_editor_20250728", "name": "str_replace_based_edit_tool", "max_characters": 4000}
```